A consultant helps a retail chain with its inventory-forecasting assistant and also has a browser session open for his own firm's Anthropic organization. He clicks a link to the Claude Console Workspaces page and sees workspaces that have nothing to do with the retailer.

Links to the Claude Console open in whichever Anthropic organization the browser is currently signed in to. To set up Enterprise Frontier Safeguards (EFS, in beta) on Claude Platform on AWS, he needs the Admin role in the retailer's Claude Console, and he gets it through AWS:

1. Open the **Claude Platform on AWS** service page in the AWS Console.
2. Select **Admin**.
3. Click **Sign in**.

He should complete this sign-in before following any Claude Console links, such as the Workspaces or Data retention pages, so that each one opens in the organization he means to configure.